A `fallback` block marks a turn that needs special handling in a Claude API conversation: such a turn has its own rule about which blocks to leave out when it is sent back. Apart from that, model switches made outside your code are treated normally under preserved thinking, the feature deciding which earlier reasoning is usable. A router, a fallback after a refusal, a server-side fallback or a turn by another provider's model all call for sending the whole conversation.